# The Launch Multi-Agent Swarm Command as an Interactive Slash Command

A Claude Code slash command is a Markdown file with optional YAML frontmatter. Some commands need input that fits poorly into simple arguments, and for those the command-development skill in Anthropic's plugin-dev plugin (GitHub repository anthropics/claude-plugins-official) recommends the AskUserQuestion tool, which presents the user with questions and labeled options while the command runs. The skill's real-world example of this style is the launch command from the multi-agent-swarm plugin. Its frontmatter reads:

```markdown
---
description: Launch multi-agent swarm
allowed-tools: AskUserQuestion, Read, Write, Bash
---
```

Four tools are listed in `allowed-tools`: AskUserQuestion, Read, Write and Bash.

Interactive mode is conditional. The command enters it only when the user has not provided a task list file, and its purpose is to help create one. In that mode the command instructs Claude to ask three setup questions through AskUserQuestion, in a fixed order: first the agent count, then the task definition approach, and last the coordination mode.

The second question is the one that branches:

```markdown
Question: "How would you like to define tasks?"
Header: "Task setup"
Options:
  - File (I have a task list file ready)
  - Guided (Help me create tasks interactively)
  - Custom (Other approach)
```

An answer of File leads the command to ask for the file path and then validate two things: that the file exists and that it has the correct format. An answer of Guided starts iterative task creation, in which task details are collected one agent at a time. Custom covers users who want to take another approach.